To look up which endpoints the Zoom SCIM2 API offers, the Zoom Plugin for Claude keeps an inventory whose methods and paths are generated from the `paths` object in Zoom API Hub's official OpenAPI document for SCIM2. The inventory mirrors that document. It sits among the references of the plugin's rest-api skill, in Anthropic's knowledge-work-plugins repository on GitHub, at `partner-built/zoom-plugin/skills/rest-api/references/scim2.md`.